Collibra's MCP server, listed in the Claude marketplace as the Collibra plugin, works with data contracts. It connects AI assistants to an organization's enterprise data intelligence platform and has four data contract tools: `init_data_contract`, `list_data_contract`, `pull_data_contract_manifest` and `push_data_contract_manifest`. The last two refer to a data contract manifest in their names.